A technical writer is drafting a runbook for her company's on-call staff. She needs two entries for the Claude platform, one for viewing a credential and one for cycling it, and she has assumed that viewing must be a GET request.

For tunnels, that assumption is wrong. The Tunnels API has two endpoints for a tunnel's token, and both use POST. Reveal Tunnel Token is:

```
POST /v1/tunnels/{tunnel_id}/reveal_token
```

Rotate Tunnel Token is:

```
POST /v1/tunnels/{tunnel_id}/rotate_token
```

In each path, `{tunnel_id}` stands for the ID of the tunnel, and only the last segment differs: `reveal_token` or `rotate_token`. Her runbook should also state that each request requires the `anthropic-beta: mcp-tunnels-2026-06-22` header and that the Tunnels API is in research preview, which means it may change without a deprecation period.